**Do artifacts made in Cowork behave like other Claude artifacts?**

Someone who creates artifacts in several parts of Claude can now expect the ones from Cowork to work the same way as the rest. Anthropic announced this on the claude.com changelog in these words: "Artifacts you make in Claude Cowork now work like any other artifact in Claude, and they're generally available." The name that the changelog gives to this type of output from Claude Cowork is standard artifacts.